Files can travel both ways between a browser test page and a Claude Code session, and each direction has its own folder. On the way out, a file is copied to `outbox/` and then served over HTTP. On the way in, images and other files land in `~/.claude/channels/fakechat/inbox/`, and the notification carries the path where they were saved. This arrangement belongs to the fakechat plugin in the `claude-plugins-official` marketplace.